**Q: I ran `/logout` in Claude Code to get rid of my personal claude.ai account. I thought that leaves my LLM gateway API key alone, since I'd already approved it?**

Not entirely. `/logout` clears the saved claude.ai login, and it also clears the approval that you gave an API key. If your gateway credential is in `ANTHROPIC_API_KEY`, you have to approve that key again after logging out. With the key and `ANTHROPIC_BASE_URL` set in your shell, run `claude` and approve the key when asked. Then check `/status` to confirm that the gateway key is the active credential source.